**Q: My inbox is full of teams asking to hook up AI agents. Honestly, I'm tempted to refuse them all until things settle. What would Anthropic's security people say about that?**

Anthropic Deputy CISO Jason Clinton warns against a blanket refusal in his CISO's guide to agentic AI. Saying "no" to these requests, he writes, produces shadow adoption, meaning employees connect agents without telling the security team. Shadow adoption has zero telemetry and generally no off switch. He is just as wary of the opposite answer. Saying "yes" without controls produces incidents, and he says the first serious agent incident at a company will set its AI program back. His alternative to both answers is making agentic risk legible and bounded.